A stored note for a catering business still says a wedding has 80 guests, and the number is now 95. Sofia, who builds the company's tools, wants to see how a change to one phrase inside an existing file is represented.

The memory tool in the beta Messages API of the Claude Platform has a `str_replace` command for this, typed `BetaMemoryTool20250818StrReplaceCommand`. It has three string fields: `path` is the file where text should be replaced, `old_str` is the text to search for and replace, and `new_str` is the text to replace it with.

```json
{
  "command": "str_replace",
  "path": "<path to the file>",
  "old_str": "80 guests",
  "new_str": "95 guests"
}
```

The command locates the change by its text, through `old_str`, and has no line-number field. None of its three strings is marked optional.